Mei maintains a shared helper that other plugins call, and she worries that one day she will change the code, forget to update the published types, and leave callers relying on a description that is no longer true.

Claude Code mods (plugins whose behaviour lives in a hooks module) guard against this. When a mod adds a noun, a member of the engine's `$`, its own hooks import the noun's types from the mod's types folder, where the noun contract `types/index.d.ts` lives. The `telemetry` mod does it like this:

```ts
import type { Telemetry } from '../types'
```

The value that the mod's `engine.create` hook returns is then checked against the noun's entry on `EngineInterface`, which for this mod is `EngineInterface['telemetry']`. Because implementation and callers are tied to the same declaration, the implementation cannot drift from what callers read.